**MongoDB's migration tutorial for Voyage AI users**

MongoDB's tutorial "Migrate your applications to use the Atlas Embedding and Reranking API" addresses one group of developers: those whose API key came from the Voyage AI platform. The setup in Claude Platform's embeddings guide uses a different credential, a model API key created in MongoDB Atlas, and refers holders of Voyage AI platform keys to this tutorial. It is part of the MongoDB documentation, at https://www.mongodb.com/docs/voyageai/tutorials/migrate-to-atlas/.